Why did Claude.ai stop using path-aware authorization server metadata discovery for Model Context Protocol (MCP) servers that lack Protected Resource Metadata (PRM)? Anthropic's draft announcement in the anthropics/claude-ai-mcp GitHub repository ties the removal, effective January 8, 2026, to a specification update. In its words, the change comes "As part of our adoption of the 2025-11-25 MCP specification", and it links to that specification's authorization page at `https://modelcontextprotocol.io/specification/2025-11-25/basic/authorization`.